**Sandbox differences on an SSH host that Claude Desktop doesn't catch**

Two differences between a remote host's sandbox and the Claude Desktop policy go unchecked: extra network hosts added by the host's own settings, and allowed folders that differ from the policy's. The opposite network case is caught from Claude Desktop 3.6556.1: when Claude Code's report lists the allowed network hosts and leaves out one that the policy names, the `reason` is `overridden`. These limits come from the nature of the sandbox status, which Claude Code reports about itself and Claude Desktop only partly matches against the policy.